To try multiagent delegation in Claude Managed Agents (beta) with the least setup, no second agent is needed. The recommended starting point lets one agent delegate to copies of itself, and lower-cost workers come later. This is done by giving the agent a `multiagent` block whose roster, the list of agents it can hand work to, has a single entry: `{"type": "self"}`. In the Python SDK that entry goes in `predefined_agents` under `subagents`.